**`next_page`, `page`, and `limit` in the Plugins API**

`next_page` is the opaque cursor returned by list endpoints of the Claude Enterprise Plugins API. Pass it unchanged as the `page` parameter on the next request, and repeat until `next_page` is `null`. Do not parse, modify, or construct the cursor. `limit` caps the rows in a page, with a default of 20 and a minimum of 1. Its maximum is 100 for plugins, installation settings, and shares, and 1,000 for versions and marketplaces. Every list is ordered newest first.